**Q: What can managers do with Darwinbox in Claude?**

Managers can review team attendance, goals and reportees (the people who report to them). That is how the Claude marketplace listing for Darwinbox's MCP server describes the manager use case, alongside separate ones for employees and for recruiters and HR teams. A manager could, for example, ask Claude to look over the team's attendance in Darwinbox. The request runs as the signed-in manager with their existing Darwinbox role permissions, so Claude sees only what that manager can already see in Darwinbox.